After a week with Anthropic's productivity plugin, a freelance event planner wants to know where Claude keeps what it has learned about her clients and vendors, so she can open the files and read them.

The plugin's memory-management skill stores memory in two tiers. The first is working memory: a file named `CLAUDE.md` in the current working directory. The skill calls it a "hot cache," meaning the short list of people and terms Claude checks first. The second is deep memory: a `memory/` subdirectory that holds the full knowledge base.

She should therefore look in two places. `CLAUDE.md` shows the people, terms and projects she deals with most, while `memory/` holds the complete glossary, profiles and project details. The plugin comes from the anthropics/knowledge-work-plugins repository on GitHub.